**Listing installation settings shows no organization-wide entry**

*I listed settings for an organization-owned Claude Enterprise plugin and only see groups. Is the org-level one missing by mistake?*

Its absence means the plugin is inheriting its marketplace's default. The organization-wide setting appears only when the plugin holds one of its own.

In the Plugins API, `GET /v1/organizations/plugins/{plugin_id}/installation_settings` returns the plugin's own organization-wide setting, if any, plus each group's setting, sorted by `created_at` descending. You can narrow it with the `target_type` filter, set to `organization` or `rbac_group`. The call needs `read:plugins`. With the Python SDK, which fetches further pages automatically:

```python
import anthropic

client = anthropic.Anthropic()

settings = client.organization.plugins.installation_settings.list(
    "plugin_01Hq3vX8kZcN2mB7pR4tY9wL"
)
for setting in settings:
    print(f"{setting.plugin_id}: {setting.installation_preference}")
```